**Started a Claude Managed Agents dream on the wrong sessions. How do I stop it, and is it safe to retry the call?**

Cancel it by ID. With the Python SDK:

```python
client.beta.dreams.cancel(dream.id)
```

A dream (research preview) is the asynchronous job that rebuilds a memory store from past transcripts, and the effect of cancel depends on its status. From `pending` or `running`, it moves to `canceled` immediately. If it is already `canceled`, the call is an idempotent no-op, so repeating a successful cancel is harmless. If it has reached `completed` or `failed`, the call returns 400. Your code should allow for that 400, since the dream may have finished between your last status check and the cancel request.